**Q: What period numbers does the dcf-model skill use for discounting?**

The discounting template in the dcf-model skill of Anthropic's financial-services repository uses periods of 0.5, 1.5, 2.5, 3.5 and 4.5 for five years of unlevered free cash flow (FCF), labeled 2024E through 2028E in the template. Each year has a row entry for unlevered FCF in $M, its period, a discount factor and the present value (PV) of that year's FCF. Below those rows come three terminal lines: Terminal FCF, Terminal Value and PV Terminal Value. All of this sits in the Discounting & Valuation part of the DCF (discounted cash flow) sheet.